The dashboard for a travel-planning assistant shows the agent launching hotel and flight searches and then going quiet. Its developer considers sending a nudge on a timer to get it moving.

In Claude Managed Agents (beta) with async tools, this pause is the designed behavior. The agent starts scripts, which make its tool calls, and it waits after each response that only starts scripts or that uses no tool. The wait ends when a script gives output, a script ends, or a message arrives. It can also end when a call becomes an MCP Task. The searches' own output therefore wakes the agent without a timer.

Two cases involve no wait: the agent continues immediately if a response that starts scripts is cut off, or if a script fails to start.